**Pagination cursors and Compliance API 429 responses**

The pagination cursor, the value that marks a client's position in a paged result, must stay where it is after a 429 Too Many Requests from the Claude Compliance API. The refused request returned no data, so the cursor obtained from the last successful page is still the correct one. Wait for the number of seconds in the `retry-after` header, then send the request again with that same cursor.